Between 2 and 4 key subtopics or angles: that is how far Claude is told to divide a topic before any searching starts in the research agent of Anthropic's claude-agent-sdk-demos repository. The stated aim is "comprehensive coverage without redundancy". The instruction forms step one, titled Break Down the Topic, of the five-step strategy in the demo's `/research` slash command.